The engineer behind a fiction-writing app lets authors choose a Claude model from a dropdown menu. He wants declined requests to be passed to a different model without writing retry code, and he has to work out which menu entries can do that.

Server-side fallback, a beta on Claude Platform that uses the header `server-side-fallback-2026-07-01`, retries a refused request on another model in the same API call. Ten models support it:

- `claude-fable-5-2`, `claude-fable-5-1` and `claude-fable-5`
- `claude-mythos-5-2` and `claude-mythos-5-1`
- `claude-opus-5-6`, `claude-opus-5-5` and `claude-opus-5`
- `claude-sonnet-5-6` and `claude-sonnet-5-5`

He can check the author's selection against this list and send `fallbacks="default"` when the model is on it. The beta is available on the Claude API and on Claude Models on Google Cloud (Anthropic managed).